Checking where a budget stands, drafting a page, logging time against a project or asking which tasks are still open can all be done from a chat with Claude, with no tab switching, according to one Claude marketplace listing. The connector making this claim is Productive's, and it says Claude receives secure access to the user's workspace on that agency management platform.